**What an ordinary web address can open**

Yusuf builds a small dashboard for his startup and prefers regular `https` addresses for its buttons. He wants one button to begin a coding session with Claude, another to resume earlier work, and a third to start with the repository and request already filled in.

Universal links under `https://claude.ai/code/...` reach all three destinations. These are web addresses for the same Code routes that the Claude mobile apps for iOS and Android handle through `claude://`. They can open:

- the new-session composer for Claude Code,
- an existing session,
- the new-session composer prefilled with a GitHub repository, a branch, and prompt text such as "Fix the failing test."

On a phone with the Claude app installed, the operating system opens the app; otherwise the browser handles the link. Users need Claude Code access on their accounts.